Agent pausing on a self-hosted Claude Managed Agents server blocks three operations for as long as the pause lasts: new sessions, messages, and tool confirmations each return a `400` error. It also changes the shape of data that clients read. On the paused agent's open sessions, `status` is an object instead of a string; the C# and Go SDKs call that field `Status`.